**Q: We have `convex.json` at our repo root and call `useQuery` from `convex/react` everywhere. I'm guessing that's enough for the Claude Code Setup plugin to suggest Convex MCP?**

Both are signals that its claude-automation-recommender skill lists, so yes. The skill recommends Convex MCP, a Model Context Protocol server, for projects using Convex as the backend, which it describes as a reactive database, server functions, auth, storage and scheduling on one platform. The signals are:

- A Convex project: `convex` in dependencies, a `convex/` directory, or `convex.json` at the repo root
- Real-time or reactive UI: `useQuery`, `useMutation` or `useAction` from `convex/react`
- Mobile with Convex: `convex/react-native` in dependencies
- AI, chat or agent features on Convex: `@convex-dev/agent` in dependencies